To turn an account ID, client ID and client secret into a Zoom access token, a backend joins the client ID and secret as `CLIENT_ID:CLIENT_SECRET`, base64-encodes the result and places it after `Basic` in the `Authorization` header. It sets `Content-Type: application/x-www-form-urlencoded` and sends this body:

```
grant_type=account_credentials&account_id=ACCOUNT_ID
```

The request is POSTed to `https://zoom.us/oauth/token`. This is the Server-to-Server OAuth token request as documented in the authentication-flows guide of the partner-built Zoom plugin.